Inspection and setup tasks suit the Claude bash tool, which has Claude name a shell command and the application run it. For data files, `wc -l *.csv && ls -lh *.csv` counts lines and lists the CSV files. For resources, `df -h && free -m` shows disk and memory. For environment setup, `export PATH=$PATH:/new/path && echo $PATH` extends the search path and prints it.